**I've worked with Bitmovin Observability for years. What are the exact names of the Claude connector's tools for impressions and for queries?**

The Bitmovin connector for Claude lists three Observability tools of each kind. The impression tools are:

```
observability_analyzeImpression
observability_fetchImpressions
observability_getImpressionOverview
```

The query tools are:

```
observability_query
observability_queryGroupBy
observability_queryTotal
```

All six share the `observability_` prefix, and multi-word names after it are in camel case. Note the difference in number: `observability_fetchImpressions` is plural, while `observability_analyzeImpression` and `observability_getImpressionOverview` use the singular "Impression".